**Code review: callback handler for connector sign-up with Claude (beta)**

This handler runs when `auth.claude.com` returns a person to our authorization server after they chose to sign in with Claude while adding our connector. The logic under review, in pseudocode:

```text
saved = Claude's authorization request, found by the returned state
if state is unknown, or iss is missing or wrong:
    redirect to Claude with error=server_error
if our sign-in request returned access_denied:
    redirect to Claude with error=access_denied
if the email address matches an account that needs a login first:
    ask for a login, then link whichever account logs in
if the browser already had a session:
    store sub on that session's account
```

**Unknown `state` or bad `iss`.** When `state` matches neither a saved request nor a flow that our product started, or `iss` is absent or incorrect, the destination is an error page on our own site. Don't use Claude's `redirect_uri` here.

**`access_denied`.** This redirect fires too early. Keep Claude's request and show our login page with a cancel option. Send `error=access_denied` to Claude's `redirect_uri` if the person cancels.

**Email match.** Linking any account that logs in is a bug. Preserve Claude's request during the login, link only when the person logs in to the matching account, and continue at the permission screen, where they allow Claude access. A different account gets no link.

**Existing session.** If we treated a logged-in person as logged out and they sign in as someone else, `sub` can't go on the earlier account. We decide which account to use, log them in to it, and name it on the permission screen.